**Q: What do the openshell-policy authors consider the biggest hole in their design, and how do they mean to close it?**

The architecture document for openshell-policy (anthropics/claude-quickstarts) points to policy writes made at the OpenShell gateway: a person's `rule approve` or `policy update` takes effect without being proved against the signed ceiling on network access. Its proposed remedy is OpenShell's gateway interceptors, which are present in 0.1.2 but have not been tried in the reference. An interceptor would give the ceiling check a gateway-side home, binding every write to a sandbox's policy, those two manual commands included. The document says this "closes the largest gap in this design" and names it the next thing to prototype.